Code that reads a Zoom Whiteboard MCP response should parse what the live server actually sends and should not infer a unique-object result from a tool's name. The Zoom plugin, a partner-built Claude plugin in anthropics/knowledge-work-plugins, gives this advice because of what one tool returned: the matched whiteboard arrived inside a list-style payload, not in an obviously single-object one. The tool in question was `get_a_whiteboard`.